**What stops a Python MCP chatbot from looping forever if Claude keeps asking for tools?**

A turn limit in your own code. The `process_query` method in the Python "Build an MCP client" tutorial appends the query to `self.messages`, the conversation history, and calls the Messages API in a bounded loop. Abridged:

```python
ANTHROPIC_MODEL = "claude-haiku-5-5"
MAX_TOKENS = 10000
MAX_TOOL_TURNS = 10

self.messages.append({"role": "user", "content": query})
final_text = []

for turn in range(MAX_TOOL_TURNS + 1):
    response = self.anthropic.messages.create(
        model=ANTHROPIC_MODEL,
        max_tokens=MAX_TOKENS,
        system=SYSTEM_PROMPT,
        messages=self.messages,
        tools=self.tools,
    )
    # ... other stop reasons end the loop here ...
    if turn == MAX_TOOL_TURNS:
        final_text.append(f"[Stopped after {MAX_TOOL_TURNS} tool-use turns]")
        break
    # ... run the requested tools ...
```

`self.tools` holds the MCP server's tool definitions, and `SYSTEM_PROMPT` is the system prompt string. If Claude still requests tools once the limit of 10 is reached, the client stops and tells the user how many tool-use turns it allowed.